Under one month is the time that it took to deploy Claude across the enterprise platform of a legal AI company, as Anthropic's case study reports it. That company is Harvey. Its Head of Applied AI, Niko Grupen, described the first feedback from beta testers as "quite strong," a remark about the initial response to Claude's arrival on the platform.